Folding or merging subagents gives the main agent write access once limited to specialists, and it can disrupt conversations a specialist used to carry across turns. For the first risk, each eval task declares its expected writes so the grader can fail anything extra, and `compare.py` reports the tasks where writes differ. For the second, every domain needing more than one turn gets a multi-turn task scored at its end. In Anthropic's single-agent-loop-kit break map these rows are "unwanted write" and "lost thread".